**Q: For technical SEO checks, what does the Windsor.ai for Organic Traffic plugin offer? Indexing and speed in particular.**

Each of those has its own slash command in this Claude marketplace plugin. The `/index-check` command takes a list of URLs and checks how Google indexes them, using Search Console URL inspection. It also reports the state of the property's sitemaps.

Speed is handled by `/page-speed-check`, which pulls from PageSpeed Insights. It gives Core Web Vitals and the performance score for the site's top organic landing pages.